The test request is the first call that a platform makes for an end customer under Enterprise Frontier Safeguards (EFS, beta) on Claude Models on Google Cloud (Google managed). Its purpose is to show that data reaches the platform's Cloud Storage bucket, and real traffic waits until that is confirmed. A new file should be listed within a few minutes by this command:

```bash
gcloud storage ls --long --recursive gs://YOUR_BUCKET_US/slab/
```